The FFmpeg flags `-f s16le`, `-ar 32000` and `-ac 1` are the key options for producing audio for a Zoom Video SDK virtual mic, according to the Zoom plugin's Windows "Send Raw Audio" example. `-f s16le` selects 16-bit signed little-endian PCM, `-ar 32000` sets the required 32000 Hz sample rate, and `-ac 1` produces a mono channel.

```cmd
ffmpeg -i input.wav -f s16le -ar 32000 -ac 1 output.pcm
```